Twenty tools make up the listed toolset of one survey integration in the Claude marketplace. Ten of them begin with `get_`: `get_page`, `get_pages`, `get_question`, `get_question_types`, `get_questions`, `get_response_count`, `get_responses`, `get_response_summary`, `get_server_info` and `get_survey`. The other ten are `add_page`, `add_question`, `create_survey`, `create_weblink_collector`, `delete_question`, `edit_question`, `generate_survey_plan`, `reorder_questions`, `search_surveys` and `update_survey`. All 20 belong to the SurveyMonkey plugin for Claude.